Tasks in a customer relationship management (CRM) system can be handled from Claude with three tools: `create-task`, `list-tasks` and `update-task`. Notes have four: `create-note` and `get-note-body`, plus two search tools called `semantic-search-notes` and `search-notes-by-metadata`. Both groups are part of the Attio integration, which connects Claude to the Attio CRM and is listed in the Claude marketplace.